**Q: My shell already exports `GOOGLE_CLOUD_PROJECT`. Which project will the Python `AnthropicGoogleCloud` client pick, and what happens if I export nothing?**

For Claude Models on Google Cloud (Anthropic managed), the Anthropic-operated Claude API reached through a Google Cloud project, the beta SDK clients resolve the project ID in this order when the constructor isn't given one:

1. `ANTHROPIC_GOOGLE_CLOUD_PROJECT`
2. `GOOGLE_CLOUD_PROJECT`
3. The project reported by Application Default Credentials, the mechanism these clients use to obtain a Google access token

So your existing variable gets used, unless `ANTHROPIC_GOOGLE_CLOUD_PROJECT` is also set, in which case that one wins. The third step applies only when both variables are missing, and it works only if the credential type carries a project. To point Claude calls at a different project than `GOOGLE_CLOUD_PROJECT` names, set the `ANTHROPIC_`-prefixed variable.